**Worked example: adding Claude as a sign-in option, seen from both sides**

Suppose a developer maintains a plugin and a companion website, and wants people to get started without inventing another username and password. Anthropic's sign-in option for Claude accounts fits this case, because developers can add Claude as a way to sign in to a plugin, an app, or a website.

**The developer's steps**

1. Check the purpose. Signing in with Claude handles account creation and login only, which matches the goal here.
2. Create an app in the Claude Console.
3. Follow the steps in the docs to add Claude as a sign-in option.

**The user's side**

Now take a person on the Pro plan who wants to add that plugin once it supports the option. Pro is among the plans in the beta, alongside Free, Max, Ultra, and Team, so this person is eligible. If they are new to the plugin, they can sign up with their Claude account. If they are returning, they can sign in with it. Either way, they add the plugin without setting up a separate login.

**Date and status**

Anthropic announced the feature in the Claude changelog on December 16, 2026, and labeled it a beta. The user-facing benefit was described for supported plugins, meaning the person in this example can use their Claude account only where a plugin offers that option.